Step 4 of the single-agent-loop-kit skill, published by Anthropic, changes how a subagent is reached: the main agent calls it as a tool and stays in charge of the conversation. Under the heading "What this does not fix", the step notes that this leaves the subagent's separate upkeep in place. The subagent still has its own prompt, its own owner and its own evals after the handoff has been replaced by a tool.